**I've run containers in production for years and they're isolated well enough. What's the actual risk of putting self-hosted Claude Managed Agents sandboxes under `runc`?**

The risk is the shared kernel. Under `runc`, the standard container runtime, the commands that agents execute use the same kernel as the Kubernetes node itself. A flaw in that kernel can hand an agent control of the node, along with every pod scheduled on it. The sandboxed runtimes, gVisor and Kata, separate agents' commands from the node's kernel, and Anthropic recommends using one of them. If `runc` is your only choice, the setup requires nodes reserved for sandboxes alone, with none of your other workloads on them.